Sign-out is a beta member action in the Claude Admin API for Claude Enterprise (claude.ai) organizations:

```
POST /v1/organizations/users/{user_id}/sign_out
```

It signs the member out everywhere and leaves their membership in place. Removal is a different request, `DELETE /v1/organizations/users/{user_id}`, which takes the person out of the organization. Both are member write calls, so the Enterprise Admin API key needs the `write:members` scope.